Plan mode in Claude Code can run on an older Opus, such as Opus 4.6, when an allowlist excludes the usual one. With `availableModels` set to `["sonnet", "claude-opus-4-6"]`, Opus 4.6 is the newest permitted Opus, so it does the planning. The substitution requires that the list permit your default Sonnet version too, and when nothing qualifies, Sonnet plans instead. This rule holds on Claude Platform on AWS and the Anthropic API, and it governs sessions using the `opusplan` alias.